Before her team adopts any new connection, Elena, an engineering manager at a travel startup, writes a short internal note on exactly which actions it gives the assistant. A developer wants Claude to work with the team's cloud phones, and she needs the complete inventory.

The connection in question is the Revyl plugin from the Claude marketplace, and its listing names six tools:

- `list_apps`
- `list_device_sessions`
- `open_revyl_workspace`
- `screenshot`
- `start_device_session`
- `stop_device_session`

Revyl's description says the plugin lists an organization's apps and latest builds, opens the Revyl Atlas map of an app's screens and flows, checks running device sessions, starts and stops live iOS and Android cloud devices, and captures screenshots. Elena adds two points to her note. Starting a device uses the organization's device time, so Claude starts one only when asked, and building apps and running tests remain in the Revyl CLI.